Nadia, a QA engineer, is testing a new helper for Anthropic's Python SDK. She passed two options that contradict each other and got only a notice that scrolled past in the test output. Later, a different bad input produced a vague complaint that could have come from any of several checks.

Both behaviours go against the CLAUDE.md guide in anthropics/anthropic-sdk-python. Conflicting parameters raise rather than warn, because a warning is easy to miss, and code should warn only when it is not also raising. For arguments that can't be combined, the guide names the builtin `ValueError`.

The vague complaint falls under a second rule: one message per failed check. Each message includes the actual value or type, so the reader can tell which check failed. Nadia files both findings with the helper's author.